A freelancer maintaining a finance bot has a long `if/elif` chain that decides which Python function to run when Claude asks for data. Each new function means another branch.

For a traditional tool calling loop with the Anthropic Python SDK, a dict from tool name to function does the job. The application iterates over `response.content` and picks out the tool use blocks, which are Claude's requests to run a tool. Each one supplies `block.name`, `block.input` and `block.id`, and the input is unpacked as keyword arguments:

```python
tool_functions = {
    "get_team_members": get_team_members,
    "get_expenses": get_expenses,
    "get_custom_budget": get_custom_budget,
}

for block in response.content:
    if isinstance(block, (BetaToolUseBlock, ToolUseBlock)):
        tool_name = block.name
        tool_input = block.input
        tool_use_id = block.id
        result = tool_functions[tool_name](**tool_input)
```

`ToolUseBlock` comes from `anthropic.types` and `BetaToolUseBlock` from `anthropic.types.beta`. The saved `tool_use_id` labels the result that is sent back to Claude.